To submit Claude requests for asynchronous processing from Go, build a slice of `anthropic.MessageBatchNewParamsRequest` values, giving each one a `CustomID` label and its message parameters. Wrap the slice in `anthropic.MessageBatchNewParams` and keep the returned `batch.ID` for later calls, while `batch.ProcessingStatus` reports the batch's state. The Anthropic Go SDK method that sends it to the Message Batches API is `client.Messages.Batches.New`.

```go
requests := []anthropic.MessageBatchNewParamsRequest{{
    CustomID: "request-1",
    Params: anthropic.MessageBatchNewParamsRequestParams{
        Model:     "claude-opus-5-6",
        MaxTokens: 16000,
        Messages: []anthropic.MessageParam{
            anthropic.NewUserMessage(anthropic.NewTextBlock("Explain tides briefly")),
        },
    },
}}
batch, err := client.Messages.Batches.New(ctx, anthropic.MessageBatchNewParams{Requests: requests})
if err != nil {
    log.Fatal(err)
}
fmt.Println(batch.ID, batch.ProcessingStatus)
```